**The JFrog Plugin for Claude Code: Purpose and Control Model**

The JFrog plugin is the official Claude Code plugin made by JFrog, and it appears in the Claude plugin marketplace. It links Claude Code to an organization's JFrog Platform so that the software supply chain can be managed, secured and governed, and so that agents have the context needed to build secure, compliant software.

JFrog's marketplace listing gives the plugin two aims. The first is to make administration of the JFrog Platform simpler. The second is to bring DevSecOps context (development, security and operations considered together) directly into the process by which agents develop software.

Governance under the plugin extends to the agent's own tools. According to the listing, the MCP tools that an agent uses are controlled through the JFrog AI Catalog, which enforces centralized allow and block policies across all agent activity. The listing says this leaves the organization with one point of control over two things: the artifacts moving through its pipelines and the tools its agent is permitted to use.

Day-to-day interaction with Claude Code stays the same. After the plugin has been installed and authenticated, a user writes to Claude Code in natural language as usual, and the requests that are relevant are routed through JFrog for action. A developer who wants to know which tools the policies permit can ask, in the wording of one of the listing's sample prompts, "Which MCP am I allowed to install?"